A technical writer has been asked to review the instructions that shape a finance chatbot's replies, and he can't tell where they are stored. In the CopilotKit finance assistant quickstart (anthropics/claude-quickstarts), the agent is defined in a file. The `ant apply` command, part of the `ant` CLI that provisions the agent, creates two persistent resources from files:

- The agent comes from `agents/financial-assistant.md`. Its frontmatter, the header block at the top of the file, is the configuration, and its prose is the system prompt.
- The agent's container comes from `environments/financial-assistant.yaml`.

The writer should read the prose of the Markdown file, since that text is the system prompt. First-time provisioning of both resources is:

```sh
ant apply agents environments
```